Ravi runs a Claude apps gateway on a virtual machine in his company's server room, not on AKS, ACI or App Service, and wants it to send model requests to Microsoft Foundry. He has a Foundry key stored in an environment variable and likes compact one-line YAML.

Outside those three Azure services, a `foundry` upstream in `gateway.yaml` can authenticate with an API key. The `${VAR}` form makes the gateway read an environment variable at boot. When the reference is written inside `{ }`, it must be quoted:

```yaml
upstreams:
  - provider: foundry
    resource: example-foundry
    auth: { api_key: "${FOUNDRY_API_KEY}" }
```

Ravi makes sure that `FOUNDRY_API_KEY` is set, because boot fails if the variable is undefined. He also notes that Microsoft Foundry API keys are project-wide and don't rotate automatically.